**Three federal JSON APIs compared**

In the source catalog for reg-feed-watcher, a skill of the regulatory-legal plugin in Anthropic's claude-for-legal repository, a JSON API is the top-ranked feed format because it is structured. RSS/Atom is rated good, an HTML page needs scraping or change detection, and email-only publishers require a Gmail or Outlook MCP. Three US federal entries in the catalog offer JSON APIs, and they differ in coverage and in access. The catalog's auth labels are None (open), Key (a free but registered API key) and Paid (a subscription). URLs were verified as of May 2026.

| | Federal Register | Regulations.gov | Congress.gov |
|---|---|---|---|
| Endpoint | `https://www.federalregister.gov/api/v1/documents.json` | `https://api.regulations.gov/v4/documents` | `https://api.congress.gov/v3/bill` |
| Covers | Rules, proposed rules, notices, presidential documents | Rulemaking dockets, public comments, supporting documents | Federal bills, laws, committee reports |
| Auth | None | Key (free) | Key (free) |
| Key from | Not needed | open.gsa.gov/api/regulationsgov/ | api.congress.gov/sign-up |

The Federal Register API is narrowed with query filters: `conditions[agencies][]=<slug>` for an agency, `conditions[publication_date][gte]=<YYYY-MM-DD>` for a starting date, and `conditions[type][]=` with RULE, PRORULE, NOTICE or PRESDOCU for a document type. Its documentation lives at federalregister.gov/developers/documentation/api/v1.

Regulations.gov serves a different purpose. The catalog recommends it for tracking at the docket level and for pulling comments.

Congress.gov covers legislation. It also publishes pre-built RSS at congress.gov/rss, but those feeds are narrower than the API and cover only bills presented to the President, most-viewed bills and floor activity.